The owner of a garden-supply wholesaler asks an internal chatbot who spent the most, and Claude's script stops to wait for database rows. The developer has the rows and needs the exact call that delivers them.

This is the continuation request of programmatic tool calling on the Claude API, in which Claude calls your tools from code in a code execution container (`code_execution_20260120` or later). With the Python SDK and Claude Opus 5.6:

```python
response = client.messages.create(
    model="claude-opus-5-6",
    max_tokens=4096,
    container="container_xyz789",
    messages=[
        original_user_message,
        assistant_message,
        {"role": "user", "content": [{
            "type": "tool_result",
            "tool_use_id": "toolu_def456",
            "content": '[{"customer_id": "C1", "revenue": 45000}, ...]',
        }]},
    ],
    tools=[
        {"type": "code_execution_20260120", "name": "code_execution"},
        {
            "name": "query_database",
            "description": "Execute a SQL query against the sales database. Returns a list of rows as JSON objects.",
            "input_schema": {
                "type": "object",
                "properties": {"sql": {"type": "string", "description": "SQL query to execute"}},
                "required": ["sql"],
            },
            "allowed_callers": ["code_execution_20260120"],
        },
    ],
)
```

Here `assistant_message` holds the paused response's blocks, `container` is its container ID, the last message contains only `tool_result` blocks, and `tools` repeats the first request.